Someone who wants to study how AI figures in designing a course, setting learning objectives, and building assessments and learning materials can find those topics in a Claude Academy course that finishes by testing them. A final quiz comes at the end and revisits what was taught. The name of that course is AI Fluency for educators.